**Recording Zoom Cobrowse sessions in Salesforce and Zendesk: a comparison**

Co-browsing lets a support agent view and assist a customer's browser in real time, after the customer shares a session PIN. The customer support co-browsing guide in the partner-built Zoom plugin for Claude (GitHub repository anthropics/knowledge-work-plugins) shows two ways to record a Zoom Cobrowse session in a support system.

*Salesforce: fields on the case.* A function named `logToSalesforce(caseId, sessionData)` updates the case and fills four custom fields, which hold the session date, the PIN, the agent's ID and the duration.

```javascript
// Log cobrowse session to Salesforce case
async function logToSalesforce(caseId, sessionData) {
  await salesforce.cases.update(caseId, {
    Cobrowse_Session_Date__c: new Date(),
    Cobrowse_PIN__c: sessionData.pin,
    Agent_Id__c: sessionData.agentId,
    Session_Duration__c: sessionData.duration
  });
}
```

*Zendesk: a note on the ticket.* Here the record is one line of text, added as a comment with `public: false`.

```javascript
// Add cobrowse note to Zendesk ticket
await zendesk.tickets.addComment(ticketId, {
  body: `Cobrowse session completed. PIN: ${pin}. Duration: ${duration}`,
  public: false
});
```

Both examples capture the PIN and the duration. The Salesforce version stores each value in its own field and also writes the agent ID and a date. The Zendesk version puts the PIN and duration into a sentence stating that the session completed, and its comment body names no agent. Salesforce records are addressed by `caseId`, and Zendesk records by `ticketId`.

Session logging is also among the guide's recommended practices. It advises tracking all sessions for compliance and logging agent actions for quality assurance. On the human side, it recommends training agents on privacy controls and establishing best practices for annotations, the visual marks that agents draw to guide a customer.